**Q: New to Managed Agents here. If my server crashes halfway through running a custom tool, will the tool be skipped or resumed when it comes back?**

It runs again. The reference custom tool loop for Claude Managed Agents (beta, TypeScript SDK) keeps each call's state from the session's own events, which is how it survives a restart. A tool that was running when the process died is executed again afterward, so make your custom tools safe to repeat.

Custom tools are the ones your code executes, through a function you write such as `callTool`, before it sends back a `user.custom_tool_result` event. Look at each tool's side effects and ask what a second execution with the same input would do. A tool that creates an order, for example, should be written so that a repeat doesn't create a second one.